**Updating instructions mid-conversation with preserved thinking**

Some applications regenerate their system prompt from instruction files, a current mode, or the date. On Claude models with preserved thinking, such as Claude Sonnet 5.6, that habit invalidates existing thinking blocks under the prefix check. The remedy leaves `system` fixed and puts new values in the latest turn. It covers the developer's own instructions and is not the approach for text editable by other people. Those own instructions are appended to `messages` as an entry with `role: "system"`, called a system message.